**Remote, interactive or local: three MCP server types**

Someone building for the Model Context Protocol (MCP) may want a server that runs remotely over streamable HTTP, one that presents embedded UI widgets as an interactive MCP app, or one that has access to the local machine and ships as an MCPB bundle. All three of these cases fall within the scope of a single plugin for Claude, MCP Server Dev, listed in the Claude plugin marketplace.